Jin, a platform engineer, has been asked to give all product teams the same starting point for writing release notes with Claude. She knows that administrators can push this out through configuration, and she needs the exact format.

In Claude Desktop on third-party platforms (3P), version 20.10192.0 or later, the `managedProjects` key holds ready-made projects. Its value is an array, and an entry has an `id`, a `name`, a `description`, and the `instructions` for Claude:

```json
{
  "managedProjects": [
    {
      "id": "release-notes",
      "name": "Release notes",
      "description": "Draft release notes in the company's format",
      "instructions": "Write one short paragraph for each change, and name the team that made it."
    }
  ]
}
```

Jin updates devices before she adds the key, since earlier versions don't recognize it. The `id` deserves care, because an entry with a new `id` makes a new project for everyone.